**Getting a strategy from a Claude Agent SDK agent with nothing executed**

Sometimes the desired result is an outline of what an agent would do, with files left untouched and no commands run. The Claude Agent SDK can direct an agent to limit itself to studying the requirements, suggesting solutions and listing detailed steps. This behavior is called plan mode. The Claude Cookbook chief of staff agent notebook, published September 12, 2025, noted that it shone in Claude Code but was not yet fully adapted to headless use through the SDK.